**Q: Web fetch can't open URLs the model makes up, so pairing it with my `run_code` tool leaves no gap, correct?**

There is a gap by default. The Claude API's web fetch tool won't fetch a URL found only in the model's output, but client-side tool results are an allowed source even when they echo model-written text. A tool that runs the model's code returns whatever it prints, so a printed URL becomes fetchable.

Exclude that tool with an `"except"` filter in `url_sources`, the parameter that narrows allowed sources:

```json
{
  "type": "web_fetch_20260318",
  "name": "web_fetch",
  "url_sources": {
    "client_tool_results": {
      "type": "except",
      "tools": [{ "type": "tool_reference", "name": "run_code" }]
    }
  }
}
```

`run_code` must be defined in the same `tools` array. A URL seen only in its output then returns `url_not_in_prior_context`.